Workflow changes, skill development, team dynamics and success measurement matter more to the successful adoption of agentic coding than the choice of a particular tool. That is the pattern Anthropic says surfaced from working with engineering teams in different industries. The claim appears in Anthropic's article "How to scale agentic coding across your engineering organization," which addresses technical leaders trying to take these tools beyond isolated experiments.